**Why a failed Claude Code tool call shows a category but no message**

A telemetry backend may show a failed Claude Code tool call labeled `"ShellError"` or `"Error:ENOENT"` with no message explaining what went wrong. Those short labels are categories, and they come from the `error_type` attribute of the `claude_code.tool_result` OpenTelemetry event. The complete message is gated separately. To receive it, start Claude Code with tool details turned on:

```bash
export OTEL_LOG_TOOL_DETAILS=1
claude
```

With this set, failures also carry the `error` attribute, which contains the full error message.